**What the compaction request omits in the Anthropic Ruby SDK**

The compaction request, which the Ruby SDK's beta tool runner sends after `#compact_before_next_turn` to get a conversation summary (`compact-2026-09-04` beta), leaves out four things. They are `context_management`, `stop_sequences`, a `tool_choice` that forces a tool (`any` or `tool`), and the output format. The output format covers `output_config[:format]`, also in each entry of `fallbacks`, and the deprecated `output_format`. The API doesn't accept these together with `compaction`, and the runner sends them again afterwards.